Because other people read the rebalance rationale memo without the conversation around it, as a books-and-records item, the review file contains no "I", "me" or "my" from Claude; it is written in the advisor's voice or in none. Client-facing material goes through /compliance first, and confidential portfolio and account data is limited to what the review requires. These handling rules come from portfolio-rebalance-review in Anthropic's Claude for Financial Advisors plugin.